Naming consistency means that all the Agent Skills in a collection for Claude follow one pattern, for example the verb + -ing style of `testing-code` and `managing-databases`. It makes four things easier:

- referencing Skills in documentation and in conversations
- understanding from the name alone what a Skill does
- organizing several Skills and searching through them
- maintaining a skill library that is professional and cohesive